**JIT, SCIM and advanced SSO: which Admin API writes they block**

Single sign-on modes decide which Admin API writes return 400 in a Claude Enterprise organization. The outcome follows what the identity provider controls:

| Identity provider's job | Modes | Operation that returns 400 |
| --- | --- | --- |
| Provisions users automatically | JIT or SCIM | Invite creation |
| Manages roles | Advanced SSO or advanced SCIM provisioning | Role updates |
| Manages membership | SCIM provisioning | Member removals |

SCIM provisioning therefore blocks both invite creation and member removal, while JIT provisioning is listed only for invite creation.